The `Container.ID` field of a Messages API response is a string in the Anthropic Go SDK, and its value is `""` when the response has no container. Code that reuses a container therefore compares the id with the empty string before copying it. In this example, `next` is the follow-up request's `anthropic.MessageNewParams`, whose `Container` already has `OfContainers` set with its Agent Skills.

```go
if response.Container.ID != "" {
    next.Container.OfContainers.ID = anthropic.String(response.Container.ID)
}
```